**Where does the system prompt go for a Claude Managed Agents agent in Python? And can I mix my own tools with the built-in ones?**

Pass it as `system` to `client.beta.agents.create` in the Python SDK. A single `tools` list accepts the built-in `agent_toolset_20260401` entry and custom tools together, so one agent can use both kinds:

```python
import anthropic

client = anthropic.Anthropic()
agent = client.beta.agents.create(
    name="Code Reviewer",
    model="claude-opus-5-6",
    system="You are a senior code reviewer.",
    tools=[
        {"type": "agent_toolset_20260401",
         "default_config": {"permission_policy": {"type": "auto"}},
         "configs": [{"name": "web_fetch", "enabled": False},
                     {"name": "web_search", "enabled": False}]},
        {"type": "custom", "name": "run_tests",
         "description": "Run the test suite",
         "input_schema": {"type": "object",
                          "properties": {"test_path": {"type": "string", "description": "Path to test file"}},
                          "required": ["test_path"]},
         "permission_policy": {"type": "auto"}},
    ],
)
```

The agent is persistent: create it once, store `agent.id`, and reuse that ID for later sessions.